After the row for an old Amazon S3 bucket vanished from the Claude Console, a developer at a bicycle maker assumed the bucket was blank. A colleague now wants to connect the same bucket for a new internal Claude tool that drafts assembly instructions.

The bucket isn't blank. In Enterprise Frontier Safeguards (EFS, beta) on Claude Platform, deleting a storage destination for customer-owned storage ends Anthropic's use of the bucket, but it removes nothing stored there. Transcripts, Safety Cases, and the team's own responses can all remain, and anyone who has access to both the bucket and its key can read them.

Before anyone uses the bucket for customer-owned storage again, the developer needs to empty it. Since the bucket keeps versions, emptying it includes the earlier versions of files along with the current ones.